Diego already summarizes conversations in his Ruby invoicing assistant by sending a special parameter on single requests. He is now moving the assistant to a helper that loops through tool calls automatically, and he plans to copy that parameter into the helper's setup.

That plan won't work. The `compaction` param, from the `compact-2026-09-04` beta, makes a request return a `compaction` block that replaces the messages it summarizes. It can't be set on the Anthropic Ruby SDK's beta tool runner, because every request in the loop would compact again. The runner offers `#compact_before_next_turn` instead, which schedules a compaction for when the current turn has finished:

```ruby
runner.each_message do |message|
  runner.compact_before_next_turn if message.usage.input_tokens > 100_000
end
```

He still passes `betas: ["compact-2026-09-04"]` to `client.beta.messages.tool_runner`, as the runner does not add the beta.